A podcast network never wants Claude to publish an episode on its hosting service. The producer's first idea is to forbid only the publish URL and leave everything else open.

With Claude Tag (API in beta, Claude Enterprise organizations only), blocking the whole host is the better choice when the team can do without it. A partial block is less dependable, since the service might offer publishing through another method or path. It also makes Agent Proxy decrypt requests to the rest of the host, which breaks client certificates and certificate pinning.

A block entry defaults to every port, method and path, so the body for `POST /domains` on the Bundle needs only the host:

```json
{
  "match": {"hosts": ["api.example.com"]},
  "action": {"type": "block"}
}
```